The report produced by `/claude-api managed-agents-secure` has three kinds of content. It lists each setting to change, with the recommended value. It lists the questions that only you can answer. It also states what the skill did not read. The subcommand, part of the `claude-api` skill bundled with Claude Code, builds this report by comparing a Claude Managed Agents (beta) agent with the guide "Secure your Managed Agents deployment", and it applies no changes itself.